A music theory teacher has plenty of opinions about AI but has never put them in order. They come out as scattered remarks in staff meetings, and she would like a position that she can state clearly.

The exercise "Exploring AI's Impact on Your Curriculum" is built for this purpose. It appears in "AI's impact and your discipline", a lesson in Claude Academy's course on teaching AI Fluency, and it helps educators systematically analyze AI's impact on their discipline and articulate their position. The work takes place in a conversation with Claude.

The estimated time is 10 minutes, but that figure is only a reference. The lesson tells educators to take their time and make their conversations meaningful, so the teacher can keep going past 10 minutes if her discussion of music theory needs longer.